`docx` is the Word member of Anthropic's pre-built Agent Skills, packages of instructions and resources that Claude uses automatically when relevant. It creates documents, edits content and formats text. Three others complete the set. `pdf` generates formatted PDF documents and reports. `pptx` (PowerPoint) creates presentations, edits slides and analyzes presentation content. `xlsx` (Excel) creates spreadsheets, analyzes data and generates reports with charts. On the Claude API, each of these names is a `skill_id` that you list, along with the Skill's `type`, in `container.skills`, and the request must include the code execution tool. Claude Code does not offer these four Skills.